Connectors let Claude reach a user's work files and systems, so it can go get what a task needs instead of working only from text pasted into the chat. Anthropic's article "Using Claude Opus 5.5 as your daily driver for knowledge work," dated November 12, 2026, calls connecting Claude this way one of the most useful steps for getting output that fits one's work. On Team and Enterprise plans, members cannot use a connector until an owner has turned it on.